`egress.mode: closed` suits self-hosted Claude Managed Agents sandboxes on Kubernetes whose commands need no network. Commands like `pip install` or a `curl` to a website fail under it. At the other end, `egress.mode: publicInternet` serves commands that need the whole internet. Code in such a sandbox can send any data it can read to the public internet, so that mode is only for agents that handle neither sensitive data nor untrusted content. Both values are set in `cma-values.yaml`.